The built-in SSH client in Claude Desktop on Windows is the client that Desktop can use in place of Microsoft's OpenSSH client. It doesn't apply everything in your SSH config. Some settings are ignored, and `CertificateFile` is one example. SSH certificates on Windows are among the setups that can work with `ssh` in a terminal and still fail, or act differently, in a Desktop SSH session.